Within `agent_with_overrides`, the per-session form of the `agent` parameter in Claude Managed Agents (beta), a field that is given a value takes the place of the agent's own value completely. No merge happens between the two. List fields show the effect clearly: a `tools` override is read as the whole set for the session. To grant one more tool, the request repeats every tool the session should keep and adds the new one to that list.